**Which managed sources deliver policy to a Claude Code machine**

To find machines running on an unexpected managed source, read the priority-ordered list that Claude Code v2.1.274 or later attaches to its `claude_code.managed_settings_resolved` OpenTelemetry event. Being listed means a source supplied at least one policy key, not that the key took effect, since sources whose keys don't apply under `first-wins` still appear. Being missing doesn't prove a source is absent, because unreadable sources and those holding only control keys are omitted. The list, highest priority first and empty when nothing delivers a policy key, is the string array `managed_settings.sources`.